Hana has scrolled through every metric her runners expose, searching for the number of sessions waiting their turn. She is about to write an exporter to estimate it.

Her search came up empty because runners in Claude Code self-hosted environments (public beta on Team and Enterprise plans) don't export a queue-depth series. The queue-depth metric `claude_code_self_hosted_orchestrator_pool_pending_sessions` belongs to the on-demand orchestrator, the optional process that starts runners as sessions queue. Hana's retail company runs a fixed fleet without one.

For her setup, backlog is shown in the web interface. She opens the **Cloud environments** admin page at claude.ai/admin-settings/cloud-environments and looks at her environment's **Activity** tab. Her Prometheus dashboards remain useful for what runners do export, such as `claude_code_self_hosted_runner_active_sessions` compared with `claude_code_self_hosted_runner_capacity` for utilization.